**If I don't exit on an error event, won't my loop wait forever? I'm new to Claude Managed Agents and nervous about leaving a Rust task hanging.**

A session that gives up tells you so with a later event: an idle or a terminated status follows the error. That makes `SessionError` something to log, and breaking on it is a mistake. Print the event's `error` field, carry on reading the stream, and leave the exit to the two status arms. With the beta Managed Agents types in the Rust SDK, and `Event` as an alias for `BetaManagedAgentsStreamSessionEvents`, the arms of the `match` look like this:

```rust
Event::SessionError(event) => eprintln!("Session error: {:?}", event.error),
Event::SessionStatusIdle(idle) => {
    if idle.stop_reason.kind() != "requires_action" {
        break;
    }
}
Event::SessionStatusTerminated(_) => break,
```